An IT administrator at an engineering firm, Ingrid keeps the firm's keys in Microsoft's cloud. She wants to register one with the firm's Anthropic organization and is unsure whether she must supply an application ID of her own.

In the Anthropic Terraform provider, `provider_config.azure` on `anthropic_external_key` takes four fields. `tenant_id` is the Azure AD tenant ID, and `key_name` is the name of the key within the vault. `vault_uri` is the Key Vault data-plane URI, either `https://{vault-name}.vault.azure.net` or `https://{hsm-name}.managedhsm.azure.net`. `client_id` is the Azure AD application (client) ID.

Omitting `client_id` uses Anthropic's multitenant app. It is provided only when using a single-tenant app registration in the customer's directory. Ingrid has no such registration, so she leaves it out and fills in these placeholders:

```terraform
resource "anthropic_external_key" "example_external_key" {
  provider_config = {
    azure = {
      tenant_id = "<tenant_id>"
      key_name  = "<key_name>"
      vault_uri = "https://{vault-name}.vault.azure.net"
    }
  }
}
```